`replacesBuiltinTools` on a `managedMcpServers` entry sends Claude's web fetch in Claude Desktop on 3P through a tool of that MCP server. It should be paired with a second setting: administrators also list `WebFetch` in `disabledBuiltinTools`. That listing covers three cases, namely older versions, Claude Code outside the app, and groups without this server. Availability also depends on the connector being on, because web fetch stops for anyone who has been given this server and has it turned off.